Update RBAC Group, a beta Claude API endpoint for Claude Enterprise organizations, answers a successful rename with HTTP 200. The example response has seven fields: `id`, `created_at`, `name`, `role_ids` (an array of role IDs), `source_type`, `type` and `updated_at`. In it, `source_type` is `"direct"` and `type` is `"rbac_group"`.

```json
{
  "id": "rbac_group_012rppKaSVsmTo6NqRDXQXNF",
  "created_at": "2024-10-30T23:58:27.427722Z",
  "name": "Engineering",
  "role_ids": [
    "rbac_role_016J8xVtKpDq3Wy9ZmN2hR4s"
  ],
  "source_type": "direct",
  "type": "rbac_group",
  "updated_at": "2024-10-30T23:58:27.427722Z"
}
```